**Why a mid-session managed settings event appears, or doesn't**

Claude Code avoids repeating identical managed settings telemetry: after the startup event, it sends another one in the same session for a change only if some attribute is different from what it last reported. Leaving `OTEL_LOG_MANAGED_SETTINGS` unset keeps the settings themselves out of the event, yet an edited setting value still qualifies as a difference and produces a new one. These follow-up OpenTelemetry events are `claude_code.managed_settings_resolved` with `managed_settings.trigger` set to `"change"`, and they require Claude Code v2.1.274 or later.